Two IDs tell the Claude API which memory to remove: one for the store that contains it and one for the memory itself. The store's ID starts with `memstore_` and goes in the path parameter `memory_store_id`. The memory's ID starts with `mem_` and goes in the path parameter `memory_id`. The beta Delete a Memory endpoint reads both from the URL, store first:

```
/v1/memory_stores/{memory_store_id}/memories/{memory_id}
```